**I have a slide deck whose style I love, plus our app's repo. Can Claude Design use either, or is it too late since I've already started?**

It can use both, and you can attach reference material at any point in a Claude Design project. The deck suits a "make it look like this" request, as do documents, screenshots of existing designs, wireframes, competitor products and other images. Linking the code repository does a different job: Claude learns your existing components, architecture and styling patterns, which makes prototypes more production-ready from the start.